**I manage a big team and nobody has spare hours to play with AI. How did Epic make room for it?**

According to Seth Hain, SVP of R&D at Epic, it starts at the top. Leaders need to spend time with the tools every day, develop a sense of where things are heading, and then use that familiarity to extend exploration time to their employees. Epic holds a Friday afternoon meeting with many of its development leads, and the company devoted one entire meeting to having them sit down and experience AI for themselves so they would have "that aha moment." Hain told Anthropic the point went beyond those four hours: it set a foundation for leadership to continue to iterate.